Claude Code, Anthropic's agentic terminal coding tool, can generate benchmark tests that measure performance improvements objectively. Anthropic's October 6, 2025 article "Optimize code performance quickly" says that tools of this kind help developers validate whether their optimizations actually deliver the expected gains. The article shows an example prompt that asks for both a fix and a measurement:

```
> Optimize this payment processing function and benchmark results
```